Three distinct failure modes show how a sandbox policy denies access. An allowed host with a disallowed route gets an HTTP 403 `policy_denied` reply from NVIDIA OpenShell itself, as with `GET /v1/models` on `api.anthropic.com`, which is outside the six permitted routes. A host named by no rule, such as `example.com`, makes `connect()` fail immediately. A path under `read_only`, such as `/etc`, yields `Permission denied` on a write. Alongside two successful writes under `/workspace` and `/tmp`, these are the results of the test prompt in the claude-quickstarts OpenShell demo for Claude Managed Agents.